**Q: So if I just type "pipeline," I get my leads scored straight away, yes?**

A: No. The lead-triage skill in Anthropic's small-business plugin treats a bare "pipeline," with no qualifier, as ambiguous, and it tells Claude not to score leads on that word alone. Claude is instructed to ask first: *"Quick pipeline overview (deal stages + total value) or prioritized call list?"* It then routes the request according to your answer. The two options are different outputs: one summarizes deal stages and their total value, while the other is the ranked list of leads to call.